Partial responses in Claude API streaming are what an application is left with when a stream is interrupted: the content received up to that point may be incomplete. Code that consumes a stream, for example through `client.messages.stream()` in the Python SDK, should be written to handle that case. It should also set timeouts, with values chosen to suit the application.